**I run Claude Code unattended. If it tries to delete the working folder with `rm` and no one is there to approve, am I right that it gets blocked?**

Yes, for the commands covered by the check. Claude Code 2.1.330 widened the set of `rm` commands that ask for approval when they are aimed at the root, the home folder, a top-level folder or the working folder. If a person is present, they get asked. Where nobody can answer, the command is refused. Keep the wording of the change in mind: it says *more* such `rm` commands now ask, which is an expansion of coverage and not a statement that every possible form is caught.